**One renovation, one running conversation**

Homeowners planning a kitchen remodel return to a contractor's chat assistant again and again with new questions. The developer has built his own bookkeeping to tie those requests into one conversation, and he wonders whether the Claude API offers something for it and whether caching would still be possible.

Message Threads in the Claude API are the feature to evaluate. They use a `thread` field, which has its own rules, and `cache_control` can be used on a thread.

There is a catch to check first: some features are unsupported with threads. He lists the API features that the assistant uses and compares them with the unsupported ones. Since remodels drag on, he also looks at how long a thread lasts, what ends one, how replay works, and the effect on price and rate limits.